Cleanup is the open question for the developer of a Java elevator-maintenance logbook. Claude checks service records over several steps while technicians watch the output, and each step hands the code a fresh live response that nothing ever closes.

In the Java SDK, `BetaToolRunner` is the tool runner (beta) that executes tools when Claude calls them. Its `streaming()` method supplies one `StreamResponse<BetaRawMessageStreamEvent>` per turn, and `stream.stream()` gives that turn's events. Every `StreamResponse` should be closed after use. Placing `try (stream) { ... }` inside the `for` loop does so turn by turn. With `lookupRecord` as the logbook's own tool:

```java
AnthropicClient client = AnthropicOkHttpClient.fromEnv();

BetaToolRunner runner = client.beta()
    .messages()
    .toolRunner(MessageCreateParams.builder()
        .model(Model.CLAUDE_OPUS_5_6)
        .maxTokens(1024)
        .addUserMessage("When was car 2 last serviced?")
        .addTool(lookupRecord)
        .build());

for (StreamResponse<BetaRawMessageStreamEvent> stream : runner.streaming()) {
    try (stream) {
        stream.stream().forEach(event -> IO.println("event: " + event));
    }
}
```